With the course's zip file extracted and his editor open, a data analyst named Sven is scrolling through the Python code looking for a line where he can paste his credentials.

The key does not go in the code. The MCP chatbot project (`cli_project.zip`) in the Claude Academy course "Claude with Google Cloud's Vertex AI" takes an Anthropic API key in the project's `.env` file, which should contain:

```bash
ANTHROPIC_API_KEY="your-api-key-here"
```

Sven replaces the placeholder between the quotation marks with his own key. This is the first of two configuration steps for the project, a command-line chatbot that pairs an MCP client with an MCP server. The second step is installing dependencies with UV (recommended) or pip, after which he can run `main.py`.